**The `--algorithm` flag of `mcp-publisher`**

`--algorithm` sets the signing algorithm for domain-based login to the official MCP Registry, which is currently in preview. It is used with `mcp-publisher login dns` and `mcp-publisher login http`, and its default value is `ed25519`. Omitting the flag is correct only when the domain's published proof record, the text that holds the algorithm and public key, declares that same algorithm, as this one does:

```text
v=MCPv1; k=ed25519; p=CmELkdW27Q+pySZRD1ezkXAG/SbeDhGWAjtuKKMKixg=
```